Priya makes soap and has chosen a layout with three picture tiles. Only one of her bars has a good photo so far, and the quick fix would be to use it in all three places.

Under the social-content-engine skill in Anthropic's small-business plugin, Claude is told never to fill an image slot with a repeated photo without asking the owner. Product grids and carousels have one image slot per product, so viewers expect each tile to show something different. The skill's Shopify reference puts the reason this way: "Three identical tiles in a 'three products' grid reads as a mistake, because it is one." The skill instead has Claude map each slot to a specific product before generating, mark the unfilled ones as missing and ask. Whether a photo gets repeated is a question for Priya to answer.